**Questions about storage in an Enterprise Frontier Safeguards workspace**

Companies that offer Enterprise Frontier Safeguards (EFS) to their customers on Claude Platform can attach a bucket in their own cloud account, known as customer-owned storage. The answers below cover a company that holds the bucket itself.

*Can we send production traffic as soon as the bucket is attached?*
Confirm first that the bucket change took effect. Before that point, Sealed Safety Data might be sent to Anthropic-managed storage rather than to your bucket.

*Can Transcripts go to one bucket and safeguards data to another?*
Use one bucket. The Admin API has two fields, `safeguards_storage` and `transcripts_storage`, and a mismatch between them means that Safety Cases and Transcripts might not arrive. Transcripts are readable copies of prompts and responses. In the Claude Console, pick the same bucket for both storage settings.

*Does batch data go to our bucket?*
No. If your organization has Legacy Zero Data Retention (ZDR), the EFS workspace won't accept new batches at all. If it doesn't, Anthropic stores batch prompts and responses outside your bucket.

*Can another Anthropic organization share the bucket later?*
Not for customer-owned storage. Once you attach it, other Anthropic organizations can't use it for that purpose.

*Can we detach a customer-managed key after attaching it?*
No. A customer-managed key is optional, but attaching one is permanent.